An engineer at a publishing house has finished connecting an editorial-calendar MCP server to Claude. The test tool call passed, and her usual checklist for infrastructure trials ends with "delete everything you created." Editors plan to use the calendar tools tomorrow.

An MCP tunnel in Claude Enterprise should be removed only when you don't need it anymore. The tunnel is how Claude reaches the MCP server: the URL of the server's connector in claude.ai is built from the route name, the tunnel domain and the server's path. Since the editors still need that connector, the tunnel and her Docker Compose deployment stay in place after verification.

The item to retire early is the setup token, if she used the **Setup token** option for certificates. An Owner revokes it as soon as setup passes, because a running install and its renewals don't need it.